Greta owns a flower shop and, separately, an event decorating business, each with its own books in QuickBooks. On Monday mornings she wants to look over both, and she expects that she will have to finish one, close everything and start over for the other.

The Intuit QuickBooks Plugin for Claude, which brings QuickBooks Online bookkeeping into Claude, removes that step. Users who manage more than one company can switch between them in a single conversation. Greta can ask for the flower shop's profit and loss report, then switch to the decorating company and ask for its cash flow report, all without opening a new conversation in Claude.